**Q: How do I see which event types an MCP server offers, from the command line? Do I have to page through the results myself?**

Use the `events/list` method of the MCP Inspector CLI. It returns every event type across all pages, so you don't write any pagination:

```bash
mcp-inspector --cli https://example.com/mcp --protocol-era modern --method events/list
```

The `--protocol-era modern` flag is needed because the Events extension (`io.modelcontextprotocol/events`) exists only on the 2026-07-28 protocol and later; a catalog entry with `protocolEra: "modern"` does the same job. When a type you expected isn't in the list, look under `excluded` in the output. The CLI reports there any event type it left out because the type's `x-mcp-header` annotations are invalid.